**The public client registration for bootstrap PKCE**

The public client registration is the first step in PKCE authentication between Claude Desktop and a bootstrap server, the HTTPS endpoint that returns each user's configuration. In the identity provider, the admin registers a native or public application with a loopback redirect URI and no client secret. An existing registration for gateway single sign-on is identical and can be reused. Microsoft Entra ID needs one extra setting, an **Application ID URI**, found under App registration → **Expose an API** → **Set**, accepting the default `api://CLIENT_ID`. Without it, the `CLIENT_ID/.default` scope does not resolve.